**Q: Once my org gets the new Claude projects, the old kind is gone, isn't it? I liked those.**

They're still around. On Team and Enterprise plans, where the new version is in public beta, the older kind are called classic projects. They stay where they are, and one list shows classic and new projects together.

You can also keep creating them. Open the New project dialog in chat or Cowork and turn off Project coordinator. Watch for that toggle, since it is on by default whenever Projects is on for your organization, so you need to switch it off in the dialog to get a classic project.